Ravi is a product manager whose engineers have finished a hosted server that brings their survey tool into Claude. The engineers asked him to handle "the paperwork" for getting it listed, and he wants to collect everything in advance instead of chasing teammates in the middle of a form.

Submitting a connector (a remote MCP server) to Claude's Connectors Directory calls for these listing materials:

- a documentation URL
- a privacy policy URL
- a support contact
- an icon

One more item depends on what the engineers built. If the server is an MCP App, meaning a remote MCP server that surfaces interactive UI, Ravi also needs carousel screenshots for the directory listing. With the materials gathered, he opens the developer portal at claude.ai/directory/manage, selects **Submit new** and chooses **MCP connector**.